Thinking combined with tool use gives a Claude API model, such as Claude Opus 5.6, room to reason about tool selection and about processing tool results. Two limitations come with the pairing. The first concerns `tool_choice`: manual extended thinking supports only `auto` or `none`, and adaptive thinking accepts forced tool use on all but certain models. The second concerns conversation history: the `thinking` content blocks of the last assistant message must be passed back to the API during tool use.